Picking the wrong `ca.crt` produces a fingerprint for a certificate authority (CA) that the install doesn't use, and the easy way to make that mistake is to reach for the newest CA. This pitfall concerns Claude Enterprise MCP tunnel installs with your own server certificate, on release 3.0.0 or later. It matters because revoking a CA still in use makes that install's requests fail immediately. The correct file belongs to the CA that signed the install's deployed `tls.crt`.